**How do I confirm my EFS workspace is writing to my bucket?**

*I turned on Enterprise Frontier Safeguards for a workspace and picked our bucket. How can I tell it's working?*

Send some test requests to the workspace, with no sensitive data in them, and watch the bucket that you chose under **Sealed Safety Data storage** in the Claude Console. After your bucket selection takes effect, new objects show up under one of these prefixes:

```
slab/
safeguards-data/slab/
```

That setting decides where Enterprise Frontier Safeguards (EFS, in beta on Claude Platform) sends Sealed Safety Data: prompts, responses and model reasoning encrypted in Anthropic's format. Your team can't read it, so you are checking that objects arrive. Wait 10 minutes after the first one before sending real traffic.